**Can we force people to look over everything Claude pulls from their own connectors before it lands in Slack?**

On the Enterprise plan, yes. An admin turns on **Require human review of every message that uses personal connectors**, found on the **Personal connectors** tab of the Claude Tag admin settings. Claude then holds every result for the requester to review, rather than just those its sensitive-content check flags. Members will see two changes: **Allow** disappears from the approval prompt, and **Auto mode** disappears from the Claude app's **Home** tab in Slack.

The Team plan has no such switch. There, and on Enterprise with the switch off, each member's own choice determines which results get held. Personal connectors are the ones on a member's own claude.ai account.